`MessageParam::OrHash` does not exist in v2 of the Claude API Ruby SDK (API version `2026-10-21`), which matters to projects that use the Sorbet type checker. In addition, `Anthropic::MessageParam` used as a Sorbet type no longer accepts a message instance. The replacement type is `Anthropic::MessageParam::Variants`, which covers the user, assistant, and system classes, and its beta form is `BetaMessageParam::Variants`. Each of the three role classes has an `OrHash` of its own.